Acknowledge first, investigate second: that's the order for handling news about a customer-managed encryption key from Claude Platform organization webhooks (beta). Whether the event is `external_key.failed` or `external_key.recovered`, your endpoint replies with a `2xx` status before testing the key. The test needs an Admin API key or a token with the `org:admin` scope, plus the key's ID from `data.id`. For an event whose `data.id` is `ekey_011CZkZFr7KpXc4nMgSvQh3w`, the validation call is:

```
POST /v1/organizations/external_keys/ekey_011CZkZFr7KpXc4nMgSvQh3w/validate
```